iOS 26.4 and Android 12 are the oldest operating system versions on which a user can run a widget made by Claude. With a supported version and an updated Claude app, the user begins by asking Claude to make a Home Screen widget, and can turn to Anthropic's Help Center articles for iOS and Android for further detail. Anthropic published these requirements for Claude Home Screen widgets, a beta feature, on December 14, 2026.